Managed Agents on Claude Platform on AWS accepts mid-conversation system messages as a `system.message` event, which applies to that turn and all later turns; the agent's own `system` field cannot change during a session. Ten models are supported: Claude Fable 5.2, Claude Fable 5.1, Claude Fable 5, Claude Opus 5.6, Claude Opus 5.5, Claude Opus 5, Claude Opus 4.8, Claude Sonnet 5.6, Claude Sonnet 5.5 and Claude Haiku 5.5. The Messages API on Claude Platform on AWS, where the instruction is a `role: "system"` entry in `messages`, has an identical list.